A contractor named Ingrid is writing validation rules for a dashboard that lists where Claude's Slack settings come from. For channels that sit under another workspace, she needs the exact identifier formats so that valid values are not rejected.

Her data comes from the `anthropic_beta_claude_tag_slack_workspaces` data source of the Anthropic Terraform provider, a public beta. The `slack_grid_channel` settings level has a nested `slack` object with Slack's own identifiers for such a channel. Under `items.sources.environment_id`, `items.sources.guest_policy` and `items.sources.instructions`, that `slack_grid_channel.slack` object has two read-only strings:

- `channel_id` is Slack's identifier for the channel. It starts with `C` or `G`, such as `C0456EFGH`.
- `workspace_id` is Slack's identifier for the workspace the channel is in. It starts with `T`, such as `T0123ABCD`.

Ingrid's channel rule therefore accepts both `C` and `G` as the first letter, and her workspace rule accepts `T`.